**The agent create response in Claude Managed Agents**

The object returned by `client.beta.agents.create` in Claude Managed Agents (beta header `managed-agents-2026-04-01`) echoes the agent's resolved model configuration, including fields the request omitted. An agent created with `"effort": "high"` shows `high`, and one created without `effort` shows the model's default effort. A value of `None` means the organization's beta header doesn't carry the feature yet. Setting `model.effort` from the Python SDK needs `anthropic>=0.118.0`.

```python
import anthropic

client = anthropic.Anthropic()
agent = client.beta.agents.create(
    name="standards_researcher",
    model={"id": "claude-sonnet-5-5", "effort": "high"},
    system="You research US middle school science standards.",
    tools=[{"type": "agent_toolset_20260401"}],
    betas=["managed-agents-2026-04-01"],
)
effort = getattr(agent.model, "effort", None)
print(f"{agent.name}: effort={effort and effort.type}")
```